# Glossary: the parts of an MCP tunnel stack and how each fails

These terms apply to MCP tunnels on Claude Platform, a research preview for which you request access at https://claude.com/form/mcp-tunnels. The Claude Enterprise version of MCP tunnels is documented apart from it.

**Tunnel edge.** The destination of your stack's outbound connection. It is the first of three layers where a request can fail, so it is the first to diagnose.

**cloudflared.** The service in your stack that connects out to the tunnel edge. It also needs a local target: the argument `--url http://localhost:8080` together with `network_mode: "service:mcp-proxy"`. Lacking a target, it logs `No ingress rules were defined` and the caller receives HTTP 500.

**Inner TLS.** The TLS session between Anthropic and your proxy. Examine it second, once the outbound connection is known to work.

**Proxy.** The `mcp-proxy` service, which routes requests toward your MCP servers and validates their IP addresses. Routing and IP validation form the third layer.

**Upstream MCP server.** The server that the proxy dials. If its hostname resolves to an address outside the RFC1918 private ranges, the proxy by default refuses it and logs `IP validation failed: <ip> is not a private address`.

**Setup component.** A Helm Job, or the `setup` service under Compose, that authenticates to the Tunnels API by trading an OIDC JWT through your federation rule.

**Federation rule.** The Workload Identity Federation rule used in that trade. Its scope must include `workspace:manage_tunnels`, and its service account must belong to the tunnel's workspace. With either one missing, the exchange still succeeds and the Tunnels API responds `403`.